A thread watching a pull request in a Claude Code project (public beta) can use your plan even after it has gone idle. A thread is the session Claude starts for one task, and this one wakes up when CI fails or a review comment arrives on its pull request. To end that behavior, ask in the thread for it to stop watching the pull request.